**Automatic offloading of oversized tool results**

Automatic offloading is how Claude Managed Agents handles a tool result that runs past 100,000 characters, or roughly 25,000 tokens. The platform writes the whole output to a file in the session's sandbox and gives the agent two things in its place: a truncated preview and the file's path. When the preview is not enough, the agent passes that path to `read`, the built-in tool that reads files from the local filesystem, and gets the full content. Nothing has to be configured for this to happen.